**Knowing when to throw away JSON from Claude**

Some responses to a `response_format` request through the OpenAI SDK compatibility layer should never be used. The JSON may have stopped partway, may be absent, or, on models later than Claude 5.5, may disagree with the schema. Recovery consists of discarding the output and trying one more time with a larger `max_completion_tokens` or `max_tokens`. If the second attempt ends identically, compare the keys and values that the prompt requests with those in the schema instead of retrying. The signal that marks these responses is `finish_reason: "length"`.